Reserving a desk on a colleague's behalf through Claude requires delegate permission in Robin, the workplace platform for desks, rooms and hybrid schedules. Users can also reserve a desk for themselves. After a booking is made, four changes are available: extending, shortening, moving and cancelling. All of this is part of the desk booking side of the Claude marketplace integration named Robin (Workplace).